After being stopped, a Claude Managed Agents agent has received nothing that says what went wrong or what the user wants now. If a person cancels because the agent was editing the wrong file, the client must send a further `user` event that names the right one. The follow-up is needed because the stopping event, `user.interrupt`, only halts work mid-task and is not shown to the agent as a message.